# `max_tokens` in a Message Batch request

`max_tokens`, a required number in the `params` of a Claude Message Batch request, sets the maximum number of tokens to generate before stopping. The model may stop before reaching it, and different models have different maximum values for the parameter. The limit applies to each call to the requested model. Because a request that uses server tools can call the model more than once, its `usage.output_tokens` can exceed `max_tokens`.

```json
"max_tokens": 1024
```